**An automatic inventory of agents and MCP servers**

Developers at a game studio keep wiring Claude to new tools, and the studio's one security engineer hears about each connection weeks later. Her wiki page listing them is never current.

Zenity, a third-party platform integrated with the Claude Compliance API, builds that inventory automatically. It discovers all Claude agents, MCP (Model Context Protocol) servers, connected resources, and non-human identities, which are identities held by software instead of people. From the moment a session starts, Zenity maps how these relate to one another and what their security posture is.

The Compliance API is offered to Claude Enterprise plans and Claude Platform customers. Since the studio is on Claude Enterprise, she asks the Primary Owner, the only person able to do so, to enable it under Organization settings > API. After an access key is created, she follows the Zenity setup guide.